Deepgram is the third-party service that handles speech-to-text in the Claude Cookbook's Python notebook on preparing interview questions from prerecorded audio (published April 10, 2024). The audio file goes to Deepgram, which returns a transcript. Anthropic's part comes afterward: the notebook passes the transcript to the Claude API as the content of a user message, and the audio itself is not part of that request.

```python
message_text = get_transcript(transcription_file)
formatted_messages = [{"role": "user", "content": message_text}]
```

Here `get_transcript` is the notebook's helper function that reads the transcript string out of Deepgram's saved JSON file.